# Troubleshooting: context from a UserPromptSubmit hook seems to be missing in Claude Code

**Symptom.** Your `UserPromptSubmit` hook, which runs on each submitted prompt before Claude processes it, is supposed to add context, and you see no sign of it.

**The transcript shows nothing.** This is expected. On exit code 0 a hook can add context through plain text on stdout or through JSON with `additionalContext`, which gives more control. Claude Code injects either one as a system reminder beginning with the hook's name, and neither creates a visible transcript entry. Confirm delivery in the debug log.

**A notice names the hook and a timeout.** The hook ran too long. Claude Code cancels a command, HTTP or MCP tool hook that reaches its timeout and discards all of its output, `additionalContext` included, while the prompt goes on to Claude without it. Command hooks run with `async: true` are the exception to this rule. The default limit is 30 seconds, so set the `timeout` field in the hook entry if the work needs more, bearing in mind that model processing waits on the hook and a stuck hook stalls the session. Set `onFailure: "block"` if the prompt should be stopped when this happens.

**The prompt was blocked with a timeout message.** An Agent SDK callback hook behaves this way when it times out on this event, because it may be serving as a policy gate that must not fail open. The session carries on.

**The text was placed in `reason`.** That field accompanies `decision: "block"` and is shown to the user, as is stderr when the hook exits 2. It is not added to context, apart from blocks of Code Mode output before v2.1.328.